**`dataclasses.replace` for resuming a Claude Agent SDK session**

`dataclasses.replace` copies a `ClaudeAgentOptions` object while changing only chosen fields, which suits resuming a session in the Python Claude Agent SDK. Setting `resume` on the copy leaves the other options as they were. A new `ClaudeSDKClient` opened with that copy continues the earlier conversation from disk when `.query()` is called. In the code, `expense_options` holds the original options and `session_id` came from an earlier run's `ResultMessage.session_id`.

```python
from dataclasses import replace

resume_opts = replace(expense_options, resume=session_id)
async with ClaudeSDKClient(options=resume_opts) as client:
    await client.query("What about $90?")
    turn2 = [m async for m in client.receive_response()]
    print(turn2[-1].result)
```